**A beta that follows the request into its retry on Google Cloud**

One beta on the original call can break the second attempt after a refusal on Claude Models on Google Cloud (Google managed). The SDK middleware that retries refused requests on another model (client-side fallback) would resend it, and this platform answers a standard-speed request containing it with a 400 error. The beta in question is `fast-mode-2026-02-01`. Don't send it there, in middleware setups or in hand-written retries. Fast mode has no need for it on the Google managed platform.